`APIError`, available as `anthropic.APIError`, covers two kinds of failure in the Anthropic Python SDK through its subclasses. The SDK raises one of those subclasses if it can't connect to the Claude API. It also raises one if the API does respond but with an error, meaning a 4xx or 5xx status. An `except` clause naming the parent class therefore catches either case.

```python
import anthropic

client = anthropic.Anthropic()

try:
    client.messages.create(
        max_tokens=1024,
        messages=[{"role": "user", "content": "Hello, Claude"}],
        model="claude-opus-5-6",
    )
except anthropic.APIError as error:
    print(type(error).__name__)
```